**If someone can sign in to Claude through our SSO, does that mean they automatically get Cowork too? I assumed SSO handled all of the access.**

On Claude Enterprise these are two different layers. Single sign-on (SSO) decides who is able to log in. Role-based access controls (RBAC) decide which Claude product surfaces a user can reach once they're in, and Claude Cowork is one of those surfaces. A successful SSO login therefore doesn't settle whether a person can use Cowork; that depends on the role side. When a colleague can log in but can't open Claude Cowork, look at RBAC. When they can't log in at all, look at SSO.